**Four assumptions that fail on a self-hosted Claude Managed Agents server**

When a session starts with a Git repository cloned in its sandbox, the self-hosted server relays the traffic between the agent and the Git host. Each assumption below sounds reasonable for that arrangement, and each is false.

**"The log says `ok`, so the push landed."**
For pushes, the server writes a `git push ref` log line with an `outcome` value. That value can be `ok` for a push the host turned down. The branch on the Git host is the thing to inspect before you regard an agent's work as saved.

**"The agent sees what my teammates merged an hour ago."**
A session's clone isn't refreshed by the server. Commits made after the clone reach the sandbox when the agent fetches them, so instruct it to fetch.

**"With `git.repository_skills` set to `false`, the agent can't see the repository's skills."**
The setting is narrower than its name suggests. Its only effect is that the server no longer points agents to those skills. The skills, kept in `.claude/skills`, remain readable in every case. Because anyone who can commit can instruct the agent through them, the check that matters is who has commit rights, made before you attach the repository.

**"Our proxy variable covers Git too."**
`HTTPS_PROXY` plays no part in Git traffic. The server opens its connection to the Git host directly, and your network has to permit that connection.